# Worked example: a GitHub assistant with an MCP server (Claude Managed Agents, Java)

This example builds an agent on Claude Managed Agents (beta) with the Anthropic Java SDK. The agent runs on `claude-opus-5-6` and gets tools from two places: the built-in toolset and GitHub's MCP server, an external tool server reached by URL.

```java
import com.anthropic.models.beta.agents.BetaManagedAgentsMcpToolsetParams;
import com.anthropic.models.beta.agents.BetaManagedAgentsUrlMcpServerParams;

var agent = client.beta().agents().create(AgentCreateParams.builder()
    .name("GitHub Assistant")
    .model(BetaManagedAgentsModel.of("claude-opus-5-6"))
    .addMcpServer(BetaManagedAgentsUrlMcpServerParams.builder()
        .name("github")
        .url("https://api.githubcopilot.com/mcp/")
        .build())
    .addTool(BetaManagedAgentsAgentToolset20260401Params.builder()
        .defaultConfig(BetaManagedAgentsAgentToolsetDefaultConfigParams.builder()
            .permissionPolicy(BetaManagedAgentsAutoPolicy.builder().build())
            .build())
        .addConfig(BetaManagedAgentsWebFetchToolConfigParams.builder().enabled(false).build())
        .addConfig(BetaManagedAgentsWebSearchToolConfigParams.builder().enabled(false).build())
        .build())
    .addTool(BetaManagedAgentsMcpToolsetParams.builder()
        .mcpServerName("github")
        .build())
    .build());
```

The `addMcpServer` call declares the server with a name and a URL, using `BetaManagedAgentsUrlMcpServerParams` from `com.anthropic.models.beta.agents`. No token appears in it, because MCP credentials are stored in a vault, a credential store that the session attaches later.

Two `addTool` calls follow. The first adds `BetaManagedAgentsAgentToolset20260401Params`, the built-in toolset. Its `defaultConfig` sets the default permission policy to `BetaManagedAgentsAutoPolicy`, and its two `addConfig` entries switch off web fetch and web search by passing `enabled(false)`. Those web tools should be enabled only when the job as described needs the web.

The second `addTool` call adds `BetaManagedAgentsMcpToolsetParams`, which gives the agent the server's tools. Its `mcpServerName("github")` repeats the `name` of the declared server, and that shared string ties the toolset to the declaration.

Agents are persistent, so this create call belongs in setup code. Store the returned `agent.id()` and reuse it when creating sessions.